# Comparison: running and updating the Claude Science desktop app on macOS and Windows

The Claude Science desktop app is the closed standalone app. Access ended on December 16, 2026 (January 8, 2027 for Enterprise), and Claude Science is now in Claude. Installed copies differ by platform in how they come to the screen and how they update.

| Situation | How an update arrives | How it installs |
|---|---|---|
| macOS, browser tab | Background check, then **Update available** | **Restart to update** |
| macOS, own window | Downloaded by the app itself | When you quit |
| Windows | Background check, then **Update available** | **Restart to update** |

**On macOS**, you start the app from the Dock or **Applications**. The first launch spends a few minutes on the runtime and the starter Python and R environments, then opens a tab in your default browser. Click **Claude Science** in the Dock if the tab doesn't show up. An update installed from inside the app can move it from the tab into its own window. From then on, **Claude Science > Check for App Updates…** in the menu bar checks right away.

**On Windows**, the background check has an off switch meant for administrators who distribute the app themselves: `auto_update = false` under `[update]` in `config.toml`. Closing the window on Windows leaves the app running, represented by an icon in the taskbar's notification area. A click on the icon reopens the window, and **Quit Claude Science** in the icon's menu stops the app.